The IDs `claude-fable-5-2` and `claude-mythos-5-2` are the preferred choices for new work in the Fable and Mythos tier on Claude Platform. The first selects Claude Fable 5.2, which is open to all customers. The second selects Claude Mythos 5.2 and is meant only for organizations verified for Mythos access. Older releases remain served and selectable by id: Claude Fable 5.1 (`claude-fable-5-1`), Claude Fable 5 (`claude-fable-5`) and Claude Mythos 5 (`claude-mythos-5`). The Python SDK can look up a model by its ID through the Models API:

```python
m = client.models.retrieve("claude-fable-5-2")
m.display_name
m.max_input_tokens
```